**Q: Do I have to get an API key to try the AskUserQuestion previews demo? I'm already logged in through the Claude CLI.**

You don't need one in that case. The Claude Agent SDK's AskUserQuestion HTML previews demo, in the anthropics/claude-agent-sdk-demos repository, accepts either of two forms of authentication: an Anthropic API key, or an existing `claude login` session. The second works because the SDK runs the Claude CLI, and the OAuth credentials that the CLI stored at login are picked up automatically.

Anyone without such a session can create a key at https://console.anthropic.com/settings/keys and put it in the demo's `.env` file. Whichever route you take, the demo also requires Node.js 18 or later.